**Using Claude Code's agent loop outside Python and TypeScript**

A team whose application is written in neither Python nor TypeScript falls outside the two languages of the Claude Agent SDK, yet it can still drive the same agent loop that powers Claude Code. The method is to launch the Claude Code CLI as a subprocess from that language, giving it the `-p` flag together with `--output-format json`.